**Is speaking to Claude limited to English?**

No. Voice mode, the feature that lets you speak to Claude and listen to its spoken responses, supports talking with Claude in many languages, so you aren't restricted to a single one.

No particular subscription tier is needed to use voice mode, since it is a beta feature on all plans: Free, Pro, Max, Team, and Enterprise. You can use it on Claude Mobile for iOS and Android, on Claude Desktop, and on the web, though it is designed to work best from a phone.